**Q: Does letting Claude think before it answers rule out zero data retention?**

It doesn't. Thinking, the Claude feature for working through a problem ahead of the answer, is eligible for zero data retention (ZDR). The eligibility comes with one condition: restrictions apply to the models designated as Covered Models. Before you count on ZDR for a request with thinking, check whether your model is a Covered Model and which restrictions it carries.

The endpoint covered is `/v1/messages` with the `thinking` field. Keep the two questions apart when you pick a model: thinking itself is available on every Claude model, while ZDR eligibility is the part that has the Covered Models restriction.